A nightly job at a weather data provider pushes a stored set of GitHub repository names to a Claude Tag Bundle, the object that lets Claude use those repositories from Slack. One afternoon a forecaster's colleague adds `acme/web` to the write access list by hand in claude.ai. By morning it is gone, because the job ran this Python SDK call:

```python
client = anthropic.Anthropic()

result = client.beta.organization.claude_tag.bundles.repositories.update(
    "capp_011CZkZjLP1cWxj5EtMmdgbq",
    repositories=["acme-labs/*", "acme/api"],
)
```

Neither route has priority. The lists can't be locked against edits in claude.ai, and whichever change comes later wins. An update replaces each list it sends and removes anything left out, so the job overwrote the manual edit. A claude.ai edit made after the job would have prevailed instead. To keep `acme/web`, the job must send it with every other current entry. The Claude Tag API is a beta for Claude Enterprise organizations only.